The runbook for a farm-sensor dashboard ends with a checklist item, "cancel the temporary credential used during install", and nobody on the team can find where to cancel it. The install linked their sensor MCP server to Claude from a cloud VM.

That checklist item can be deleted. With programmatic access, the setup component for MCP tunnels on Claude Platform (research preview) authenticates through Workload Identity Federation, which relies on the host's OIDC identity provider. It uses that access to fetch the tunnel token, generate a CA and server certificate, and register the CA with Anthropic. Workload Identity Federation tokens are short-lived, lasting 1 hour by default, and they expire without any action. Once `docker compose run --rm setup` finishes, nothing is left to revoke. A later run of the setup component, such as one to rotate the tunnel token, calls for a freshly minted `ANTHROPIC_IDENTITY_TOKEN`.